**`ClaudeAgentOptions` and structured output schemas**

`ClaudeAgentOptions` is where a Python Claude Agent SDK agent receives its schema for structured output, the feature that returns JSON validated against a developer-defined shape. The exact parameter name may vary by SDK version. Anthropic's agent-sdk-workshop shows the key `output_schema`, but only conceptually:

```python
options_kwargs["output_schema"] = output_schema
```

To find the real name, look up `ClaudeAgentOptions` in the Python SDK reference and search for "structured" or "schema".